# How to set up a Ruby MCP client project

The Ruby version of the Model Context Protocol (MCP) tutorial "Build an MCP client" produces an LLM-powered chatbot client that connects to MCP servers. These steps prepare its project folder.

**1. Check the prerequisites.** You need a computer running macOS, Windows or Linux, an Anthropic API key, and Ruby 3.2.0 or higher. The Ruby minimum is set by the Anthropic Ruby SDK.

**2. Create the project and install three gems.** On macOS or Linux, run:

```bash
mkdir mcp-client
cd mcp-client
bundle init
bundle add anthropic dotenv mcp
touch client.rb
```

`bundle init` writes a Gemfile and `bundle add` adds the dependencies. Windows PowerShell uses the same commands except the last, which becomes `new-item client.rb`.

**3. Store the API key.** Get a key from the Claude Console and write it to a `.env` file. The key has to stay secure, so list that file in `.gitignore` as well:

```bash
echo "ANTHROPIC_API_KEY=your-api-key-goes-here" > .env
echo ".env" >> .gitignore
```

**4. Start `client.rb`.** Four `require` lines open the file, followed by an `MCPClient` class. Its constructor sets three instance variables to `nil`, one each for the MCP client, the transport and the Anthropic client:

```ruby
require "anthropic"
require "dotenv/load"
require "json"
require "mcp"

class MCPClient
  def initialize
    @mcp_client = nil
    @transport = nil
    @anthropic_client = nil
  end

  # methods will go here
end
```

The methods that connect to a server and process queries go inside this class.